**Annotated listing: a headcount job in Go**

The Go fragment below counts the members of an Anthropic organization through the Claude Admin API. The Go SDK exposes that API under `client.Beta.Organization` in releases from August 26, 2026 on.

```go
params := anthropic.BetaOrganizationUserListParams{Limit: anthropic.Int(10)} // (1)
users := client.Beta.Organization.Users.ListAutoPaging(ctx, params)          // (2)
count := 0
for users.Next() {      // (3)
	_ = users.Current() // (4)
	count++
}
if err := users.Err(); err != nil { /* handle */ } // (5)
```

1. The parameter struct for the member list is `anthropic.BetaOrganizationUserListParams`, and its `Limit` field takes a value wrapped in `anthropic.Int`. Param types for other Admin API calls in Go are named on the same pattern.
2. `ListAutoPaging` takes a context and the params. It returns an auto-pager, an object that fetches further pages as the caller moves through the results.
3. `Next()` drives the loop by stepping to the following member, across page boundaries.
4. `Current()` hands back the member at the pager's position. A headcount discards it, and an export would write it out here.
5. `Err()` is checked once the loop has ended, and failures are handled at this point. The job should publish `count` only after this check passes.

A report usually identifies the organization that it describes. That information comes from `GET /v1/organizations/me`, and the Go method for it is `client.Beta.Organization.Get(ctx)`. Developers who know the Python call `client.beta.organization.retrieve()` or the CLI command `ant beta:organization retrieve` tend to search for a Go method with that verb, but the Go name is `Get`.